Claude Enterprise includes data protection and visibility features that Anthropic describes for security teams. Data from Enterprise organizations is encrypted both in transit and at rest. Security teams on Enterprise plans can see how Claude is being used through audit logs and a Compliance API, which works with more than 100 security and compliance tools, including Splunk and CrowdStrike.